`:streamRawPredict` and `:rawPredict` are endings of the Agent Platform endpoint URL, and they tell apart the two modes of calling Claude Models on Google Cloud (Google managed). A URL that finishes with `:streamRawPredict` is for a streaming request. A URL that finishes with `:rawPredict` is for a request that doesn't stream. In both cases the URL also names the Claude model, which is why a cURL body leaves `model` out.